The internal-investigation skill in the employment-legal plugin of Anthropic's claude-for-legal repository opens every file, log, memo and summary it produces with a work-product header. That header differs by user role and comes from `## Outputs` in the plugin's configuration file:

```
~/.claude/plugins/config/claude-for-legal/employment-legal/CLAUDE.md
```

From the same file, the skill has Claude read the escalation table and any investigation protocols noted there.